The Zoho Desk plugin for Claude has three MCP tools for search: `searchTickets`, `searchContacts` and `searchAccounts`, one each for tickets, contacts and accounts. Alongside them, `getAccount` retrieves an account and `getContact` retrieves a contact. The plugin also includes `createTask`, which creates tasks. All six are part of its tool set for automating Zoho Desk customer support workflows.